**Long sessions need more memory, not a bigger number**

When sessions on a self-hosted Claude Managed Agents server end because their threads have grown too large to read, the fix is to raise the container's memory limit. The default read limit depends on that memory limit, so going to 10 GiB, for example, yields a read limit of 2 GiB. Editing the cap directly while memory stays the same can exhaust the server's memory. The cap in question is `limits.max_event_read_bytes`.